A feature branch that was cut from `develop` is often better compared with `develop` than with the repository's default branch. Claude Code's cloud review, ultrareview, uses the default branch as its base unless you say otherwise. To choose another base, type that branch's name after the `ultra` argument of the `/code-review` command. For a base called `develop`, the full command is `/code-review ultra develop`. Running it requires authentication with a claude.ai account, among other requirements.